**Odd thing: our collector shows both a sandbox problem and a policy problem for one SSH host, yet the user sees only one notice. Bug?**

It's expected with Claude Desktop 3.6556.1 or later. An SSH session that already shows either the `overridden` sandbox message (the sandbox policy "isn't fully applied" on the host) or the policy message, which can appear when the host's Claude Code managed settings replace your policy, holds back the other one until the first no longer applies. Only the message is delayed. Your collector still receives the event for the check whose message is held back, and the **Sandbox** row that appears when the user enters `/status` still shows the sandbox's state.